Until now, a craft brewery's inventory bot has returned keg counts as a schema-shaped reply. A refactor turns that step into a function Claude calls with validated arguments, and the developer updating the project's architecture notes asks whether the paragraph on what gets stored needs a rewrite.

It can stay nearly the same. Strict tool use (`strict: true` on tools) runs through the same grammar pipeline as JSON outputs (`output_config.format`), so the Claude API's zero data retention (ZDR) terms for structured outputs cover it too. Eligibility is qualified, and restrictions apply to Covered Models.

Only the JSON schema is cached, for up to 24 hours since last use. Prompts and responses aren't retained beyond the API response, unless a model's own data retention requirements apply or where needed to comply with law or combat misuse.